A chess-coaching app on the Claude Messages API keeps one long conversation per game. For quiet positions it asks Claude to work lightly, and for sharp tactical moments it raises the request's top-level effort setting. The developer notices that those moments cost far more than expected.

Changing the top-level effort partway through a conversation can invalidate all or part of the prompt cache, the mechanism that reuses the conversation's repeated prefix. On the Messages API, the top-level effort shapes the rendered prompt. A raw-API probe on a current top-tier model saw the full prefix re-billed on 3 of 3 effort switches, and on none of 9 continuations at the same effort.

To see whether this explains the bill, the developer can compare `cache_read_input_tokens` on turns that switch effort with turns that don't. The per-message form of effort keeps the cache on the models and `thinking` settings that accept it.